The credit token is the item that ties a refused Claude API request to fallback credit on Claude Platform. A refusal is a response in which Claude declines a request, and only in certain cases does a refusal have a credit token. Holding a token is one part of redemption. The other part concerns the retry, meaning the request sent again after the refusal, which must match certain conditions in order to redeem the credit. The Fallback credit redemption reference lists both the cases that yield a token and the matching rules for the retry.